After subscribing to the Claude Ultra plan, a podcast producer named Lucia still ran into a cap partway through a long session. She had confirmed her phone number at checkout and assumed that this made her account fully checked. Now she is hunting for a form to fill in.

No such step is needed. What Lucia hit is most likely the temporary limit that applies to Ultra accounts that aren't verified yet. Anthropic verifies Ultra accounts automatically, to help prevent fraud and abuse, using factors like account and payment history. When her account is verified, Anthropic removes the temporary limit automatically, and she then has no five-hour limit, though her weekly limits still apply.

The phone check caused her confusion. Verifying a phone number at checkout is a separate step from account verification, and it doesn't remove the temporary limit.